The standard Claude API error format also applies to the Compliance API. An error response has a non-2xx status code, a `request-id` response header, and a JSON body whose `error` object contains `type` and `message`:

```json
{
  "error": {
    "type": "permission_error",
    "message": "Missing required scopes. Got: ['read:compliance_activities'] Needed one of: ['read:compliance_user_data', 'read:org_audit']"
  }
}
```

Include the value of `request-id` when escalating the failure to support.